**I'm just a user. What do I do with this message?**

*A writing tool built on Claude suddenly shows "The block is bound to a different conversation" whenever I reply. I didn't build it. Did I break something?*

Do two things: begin a new conversation, and let the app's maintainer know about the error. Resending your reply won't help, because the stored history still contains whatever the app's code changed.

The message comes from preserved thinking, a feature of models such as Claude Sonnet 5.6 and Claude Opus 5.6. Claude's reasoning is saved in thinking blocks, and a prefix check rejects a block when the content before it has changed. The fix is in the app's code. New conversations can run into the error as well until the maintainer stops that change.